A platform administrator works at a Claude for Enterprise organization that has HIPAA enabled. As Claude Code rolls out, developers ask why certain features that friends at other companies use aren't available to them. Meanwhile, a colleague proposes sending all traffic through an internal proxy for logging.

The Claude Code HIPAA configuration bears on both points. It is meant for Claude for Enterprise organizations with HIPAA enabled, and under it some Claude Code features are turned off while others are off by default. The administrator should expect a reduced feature set and tell developers so.

The proxy idea needs caution. A gateway is a service placed between developers and the provider, such as a Claude apps gateway or another LLM gateway, and sessions that pass through one aren't eligible for the HIPAA configuration. The administrator should check how developers sign in and connect before adopting it.